Asking permission nine times makes an automated skill worse than manual work, yet some steps must wait for the owner. The balance struck in Anthropic's Small Business plugin is to gate the consequential and the ambiguous and let the rest run: sending, spending, publishing and deleting always require approval, as does any step at which the owner hesitated. The `build-agent` skill sets this rule for the skills it writes, and it points Claude to `reference/skill_authoring.md` for the placement and phrasing of gates.